An owner's choice of where to view their content calendar has to survive between sessions, and updates should land in only one place. Anthropic's Small Business plugin handles this with a single line that Claude is told to check before anything else on each run, updating the location it names and no other. That location can be the artifact (the default, also used when the line is absent), `notion: <page name or link>`, or `trello: <board name>`. The line is the `Home:` line, placed at the top of `content-calendar.md` by the social-content-engine skill.